**Need to change request-response logging for Claude Opus 5.6 on Google managed Claude. How do I avoid knocking out data sharing?**

Put `updateMask` in your `setPublisherModelConfig` request and give it the value `loggingConfig`. That keeps data sharing on while the logging configuration changes.

On Claude Models on Google Cloud (Google managed), these are two distinct settings. Request-response logging is Agent Platform's service for recording prompts and completions, and data sharing gives Anthropic access to your prompts to Claude Opus 5.6 and its responses. Preserving data sharing matters because Claude Opus 5.6 returns a 403 error without it, except in projects approved for zero data retention with that model.